**How to read the Claude Code dashboard in the Claude Console**

This dashboard is for API customers who use the Claude Console.

**1. Open it.** Go to platform.claude.com/claude-code with a Developer, Billing, Admin, Owner or Primary Owner role.

**2. Gauge activity.** **Active users** and **Sessions** give daily counts of the people using Claude Code and of their sessions. **Lines of code accepted** sits alongside them as a measure of accepted edits.

**3. Interpret the Suggestion accept rate with care.** It is the percentage of permission decisions for the Edit, Write and NotebookEdit tools that were approvals. An approval counts whether a person gave it or it came from a permission mode, a rule or a hook, so a high rate doesn't show that developers approved each edit by hand.

**4. Check Spend.** This metric shows daily API costs in dollars. Every spend figure in the dashboard is an estimate meant for analytics, and actual costs are on the Cost page.

**5. Break the numbers down by person.** The team insights table follows the date range selected at the top of the dashboard, and it covers the last 30 days unless you change it. It has three columns:

| Column | Meaning |
| - | - |
| Members | Users and API keys with reported Claude Code usage in the range |
| Spend | Estimated total API costs per user |
| Lines accepted | Lines per user that Edit and Write added or removed in accepted edits |

Someone who signs in with OAuth is listed by email address, while someone who uses an API key is listed under that key's name.